**`role` and `stop_details` on a beta Messages API response**

Two fields of the message returned by Claude's beta Messages API (`POST /v1/messages`) are `role` and `stop_details`. The `role` field is the conversational role of the generated message and is always `"assistant"`. The `stop_details` field gives structured information about why model output stopped. It is `null` when the `stop_reason` has no additional detail to report.

```json
{"role": "assistant", "stop_details": null}
```